Retrieving Slack messages can take seconds, or it can take much longer with more chance of error, depending on the route. The slow route is screen navigation with computer use, where Claude clicks through the app; it is in beta in Claude Desktop (macOS and Windows) on Pro, Max, and Ultra plans. The quick route is a Slack connector. Because Claude typically goes for the fastest method in Claude Cowork, it uses a connector when one is available, and connectors are also the most reliable option.